`anthropic.claude-opus-5-5` is the model ID of Claude Opus 5.5 on Amazon Bedrock. A second listing, Amazon Bedrock (bedrock-runtime), uses a longer ID, `global.anthropic.claude-opus-5-5`. Both differ from the Claude API ID, `claude-opus-5-5`: the first adds the prefix `anthropic.`, and the second adds `global.anthropic.` in front of the base name.